**Can't find `tool_decision` in my backend**

*Searched my traces for `tool_decision` from the Claude Agent SDK and got nothing. It's a span, right?*

It is a log record, and its exported name has a prefix. Audit events from the Claude Agent SDK, including `tool_decision`, `tool_result`, `mcp_server_connection`, and `permission_mode_changed`, export as OpenTelemetry log records whose names start with `claude_code.`. Search your logs for `claude_code.tool_decision` instead of the bare name, and apply the same prefix to the other three events. Log events are also a signal independent of traces and metrics, with their own exporter, which is enabled with `OTEL_LOGS_EXPORTER`. Turning on tracing alone does not enable them.